Zoom WebSockets need no exposed endpoint, according to the security row of the comparison in the Zoom plugin's guide "Retrieve Meeting Details and Subscribe to Events". Webhooks, which deliver Zoom events to a server as HTTP requests, differ on this point. The guide says they require a public endpoint plus signature verification.